ERP Pre-Sync and ERP Post-Sync are the two TRES Finance reports that the tres-report-advisor skill, in the TRES Finance plugin for Claude Code, recommends for ERP (enterprise resource planning) sync issues. ERP Pre-Sync, API type `PRE_SYNC_JOURNAL`, previews journal entries and helps find misconfigured transactions before the sync. ERP Post-Sync, API type `POST_SYNC_JOURNAL`, is the audit trail of synced entries; it is used to verify what was actually sent to the ERP and to check for failed syncs.